"Upload fails" is one of the common issues listed for Zoom Video SDK BYOS (Bring Your Own Storage), the feature that sends cloud recordings directly to your Amazon S3 bucket. The BYOS guide in the partner-built Zoom plugin of Anthropic's knowledge-work-plugins repository gives invalid credentials as the cause. Its fix is to verify the AWS access key or the IAM role. BYOS authenticates by one of these two means: an access key, or an IAM role under Cross Account Access.